**`createMcpExpressApp()` and the `Host` header**

`createMcpExpressApp()` in the MCP TypeScript SDK includes DNS rebinding protection that accepts only `localhost`, `127.0.0.1`, and `[::1]` in the `Host` header. This matters when a local server is exposed to Claude through a tunnel, which gives it a public URL. A request carrying the tunnel's hostname in `Host` gets a `403` with this message, and Claude's connection fails:

```
Invalid Host: <hostname>
```